Other developers have already published tool servers for the services that Rafael's travel-planning app depends on. Rafael, who works alone, was about to rewrite those integrations himself so that his app could use them with Claude.

He might build just an MCP client instead. Under the open standard MCP, a client connects to existing MCP servers built by other developers, so Rafael does not have to write a server of his own. Implementing only one side is the typical pattern in real-world projects.

The Claude Academy course "Claude with Google Cloud's Vertex AI" shows the client's role in its command-line chatbot project, where the MCP client handles user interactions, communicates with Claude, and talks in both directions with a separate MCP server. The course builds that server as well, purely for educational purposes.